**Two ways a linked customer is brought back after an app change**

After a developer alters a Claude Platform OAuth app (beta) that uses Linked billing, an existing customer may need one of two follow-ups. In the first, the customer stays linked, keeps their current user profile, and repeats the approval from their original linking. This is called approving again. In the second, the developer follows the dedicated procedure named Link a customer again, which handles each case. This is called linking again. Adding a refresh token needs the first, and recovering from an archived operator service account needs the second.